Custom role admin permissions in Claude Enterprise hand specific administrative areas to members who aren't Owners, but they leave out keys and Console work. API key management, workspace settings, and Claude Console administration aren't covered. Neither are Compliance API settings or security-key administration. All five remain available only to Owners and Primary Owners, even for members who hold admin permissions through a custom role.